**Code review: a model upgrade that keeps a prefill**

A pull request moves a Python SDK call to the Claude Messages API from `claude-opus-4-5-20251101` to Claude Opus 5.6 and changes nothing else:

```python
message = anthropic.Anthropic().messages.create(
    model="claude-opus-5-6",
    max_tokens=1,
    messages=[
        {
            "role": "user",
            "content": "What is Latin for ant? (A) Apoidea, (B) Rhopalocera, (C) Formicidae",
        },
        {"role": "assistant", "content": "The answer is ("},
    ],
)
```

**Blocking: this request returns a 400 error.** The trailing `assistant` message is a prefill, text that Claude is asked to continue. The API takes a prefill on Claude 4.5 and earlier models only, and only while the model is not retired on the platform in use. Claude Opus 5.6 is outside that group. Remove the `assistant` message and ask in the system prompt for only the answer's letter.

**On `max_tokens=1`.** That value belonged to the old pattern. On Claude Opus 4.5, the prefill `The answer is (` made the letter come first, so one token yielded `C` with `stop_reason` set to `max_tokens`. Without the prefill, set the limit high enough for the whole response.

**On downstream parsing.** With a prefill, the response's `text` carries only the continuation, so callers that wanted the full string joined the prefill to it. Any such join should be deleted along with the prefill, and the letter read from the `text` block.

**On reverting instead.** Claude Opus 4.5 is deprecated on Anthropic-operated platforms, and Claude Sonnet 4.5 is already retired there, so all requests to Sonnet 4.5 on those platforms fail. Partner-operated platforms decide their own retirement schedules. The recommended replacements for both models do not accept a prefill either.